The Claude Enterprise analytics and cost controls that Anthropic announced on July 2, 2026 were additions to a set of controls the company already provided. That existing set consisted of spend caps at every level, access and model routing, a usage analytics dashboard with exports and an Analytics API, and effort controls. Anthropic described the new features as the newest part of a control surface it had been building on for months.